**Did the rejected upgrade leave the data half changed?**

A server for a school-timetable assistant crashed during shutdown, and the developer started the new release of self-hosted Claude Managed Agents seconds later. The log answered with `servers of another release are still running`, and the developer began hunting for a backup.

This message calls for a retry rather than a restore: the migration (the schema change that runs ahead of the servers) was refused, and the database is unchanged. The crash explains the message, because a server that didn't shut down cleanly still counts as running for 20 seconds.

Go back to the "Stop running work" step of the upgrade and repeat from there, confirming that every server stops. After an unclean shutdown, wait the 20 seconds before trying again.